A consultant named Tomás drafts market analyses and writes small scripts to clean his clients' spreadsheets. He has relied on Claude Sonnet 4.6 for this work and wonders whether the newer release improved the things he actually does, or something unrelated to them.

Anthropic's changelog entry for Claude Sonnet 5 names four areas. According to Anthropic, Sonnet 5 made substantial gains over Sonnet 4.6 in reasoning, tool use, coding, and knowledge work. Tomás can match that list against his week: his analyses are knowledge work that depends on reasoning, and his cleanup scripts are coding. The remaining item, tool use, matters to anyone whose model calls outside tools. The baseline for the claim is specifically Sonnet 4.6, and the word "substantial" is Anthropic's characterization of the improvement.